Two copies of the same Helm release are planned for a comic-book subscription service: one keeps the name `mcp-tunnel`, the other will be called something else. The developer needs to know which cluster identity each one presents to Anthropic.

In the Anthropic Helm chart for MCP tunnels on Claude Platform (research preview, access by request), the setup component runs under its own ServiceAccount in the release namespace. For release `mcp-tunnel` in namespace `mcp-tunnel`, that account is `mcp-tunnel-setup`, and the Workload Identity Federation rule uses this subject:

```
system:serviceaccount:mcp-tunnel:mcp-tunnel-setup
```

The second release can't be assumed to match, because the account name follows Helm's `fullname` convention. Before creating its rule, the developer confirms the name from the rendered chart:

```bash
helm template <release> ... | grep -A2 'kind: ServiceAccount'
```